"Do I have to convert these symbols first?" wonders a developer on a food truck locator. The Ruby app picks its Claude settings as plain symbols, and the developer has started a lookup table that maps each one to a long constant name.

No conversion is required. Enum parameters in the Anthropic Ruby SDK have a "relaxed" type, which accepts either an enum constant or its literal value.

```ruby
anthropic.messages.create(
  max_tokens: 1024,
  messages: [{role: "user", content: "Hello, Claude"}],
  model: :"claude-opus-5-6",
  service_tier: :auto
)

anthropic.messages.create(
  max_tokens: 1024,
  messages: [{role: "user", content: "Hello, Claude"}],
  model: Anthropic::Model::CLAUDE_OPUS_5_6,
  service_tier: Anthropic::MessageCreateParams::ServiceTier::AUTO
)
```

Both calls are permitted. The difference lies in typing: the constants are tagged symbols, primitives at runtime that carry the enum's type for the Sorbet type checker, and using them preserves that tagged type information.